**Q: The skills analytics API says one skill has `estimated_overage_spend` of "1250". Did it really cost us $1,250?**

No, that is $12.50. The Claude API's Get Skill Usage endpoint (`GET /v1/organizations/analytics/skills`, Claude Enterprise plan, `read:analytics` scope) returns `estimated_overage_spend` and `attributed_list_price` as decimal strings in the minor unit of `currency`, which for USD is cents.

```json
{
  "estimated_overage_spend": "1250",
  "currency": "USD"
}
```

Parse the strings as decimals rather than integers, because `estimated_overage_spend` can contain fractional cents, and divide by 100 to get dollars. The `currency` field is an uppercase ISO-4217 code. It is always "USD" when either amount is populated, and it is null when both amounts are null.